A solo attorney in a small town already drafts with Claude, but she wants her research tied to American cases, statutes and regulations themselves. She wonders whether Claude can be given tools for that kind of material.

Descrybe Legal Engine, a plugin listed in the Claude marketplace, addresses this need. Its listing carries the tagline "Ground your work in clean, structured U.S. primary law." The plugin's Descrybe Connector gives Claude access to legal research tools for working with primary law. According to the listing, those tools cover jobs such as searching cases, searching statutes and regulations, retrieving case PDFs and verifying quoted language against known cases.

To set it up, she goes to the listing at claude.com/marketplace/plugins/descrybe and selects "Add to Claude", which opens in a new tab.